**Decision guide: can our healthcare organization use Claude Tag?**

Answer these questions in order before adopting Claude Tag, the Claude app for Slack channels.

**Does the work involve protected health information (PHI)?** If so, Claude Tag is the wrong place for it, because the app falls outside Anthropic's Business Associate Agreement (BAA). If not, you can proceed, as long as PHI never reaches a channel, direct message, or connected tool that Claude can read.

**Does your Claude organization have any of the following?**

- Zero Data Retention (ZDR)
- Customer-managed encryption keys
- The HIPAA configuration applied to Claude Code (local mode) and Cowork (local mode)

Any one of them makes Claude Tag unavailable in that organization. Ask your account team about creating a separate Claude organization without those policies, and connect your Slack workspace to the separate one instead.

**Are you on the Enterprise plan?** Confining Claude to approved channels depends on a setting that turns Claude on or off for an individual channel, and that setting comes with Enterprise. The plan is required on top of the general prerequisites for Claude Tag.

**Can you commit to all three safeguards?** The setup has three parts: Claude works only in approved channels, direct messages are turned off, and only PHI-free tools are connected.

**Have legal and compliance seen the setup?** Anthropic's configuration guidance is not legal advice. Your legal and compliance teams should review the arrangement before anyone turns Claude on.